**Google Vertex AI setup wizard in Claude Code**

The Google Vertex AI setup wizard is an interactive flow that Claude Code, Anthropic's agentic coding tool for the terminal, added in version 2.1.98. It opens from the login screen when the user selects "3rd-party platform". From there it guides the user through GCP authentication, project and region configuration, credential verification, and model pinning.